**Tool results come from my code, not from Claude. Surely I can blank out old ones without affecting Claude's saved reasoning?**

Who wrote them doesn't matter. Preserved thinking on the Claude API ties each `thinking` block to the conversation before it, and a `tool_result` that has been sent is part of that conversation. Trimming or clearing it afterwards is diagnosed as pattern `tool_results_rewritten`, kind `blocks_modified`.

Limit each output's size before you send it the first time. To clear results later, use server-side context editing: `clear_tool_uses_20250919`, under the beta `context-management-2025-06-27`. Pruning on the client is acceptable only at a declared boundary, such as a user-invoked reset, and the prune must be a pure function of the growing history.